A support bot for industrial printers sends the same 100,000-token service manual to Claude Fable 5.1 with every technician's question. At the base input price of $10 per million tokens (MTok), the manual alone adds $1 to each request.

Prompt caching addresses this by storing the repeated content and charging a lower rate when it is read back. Claude Fable 5.1 has three caching prices:

- A 5-minute cache write costs $12.50 / MTok.
- A 1-hour cache write costs $20 / MTok.
- A cache read costs $0.25 / MTok, which is 2.5% of this model's base input price.

Writing the manual to the cache costs $1.25 at the 5-minute rate or $2 at the 1-hour rate. Each later read costs $0.025 in place of $1. The 2.5% read rate does not hold for every Claude model.